**Four leftover settings to clear before 0.20.0**

A university's course-catalog assistant was set up quickly: everyone became an administrator, internal addresses were unencrypted, and the example key was never changed. Its maintainer wants to know what will break when self-hosted Claude Managed Agents moves from 0.17.0 or earlier to 0.20.0.

The new release doesn't start with any of these:

- **`admin` for everyone**, through `default_role` or a group pattern such as `*`. Give `admin` only to named groups, and expect callers with a lower role to see only what they created.
- **An `issuer_url` that starts with `http://`.** Move the issuer to HTTPS.
- **A secret manager address that starts with `http://`.** Use `https://`, including in variables such as `AWS_ENDPOINT_URL`.
- **The sample server API key**, `<pick-a-strong-server-api-key>`. It is publicly known, so replace it.